The `default` case of a status switch in the Claude API Go SDK receives every API error that earlier cases, such as `404` and `429`, did not match. Two values on the unwrapped `*anthropic.Error` describe what arrived there: `apierr.StatusCode` gives the HTTP status and `apierr.RequestID` gives the request ID.

```go
switch apierr.StatusCode {
case 404:
    // bad model ID / resource
case 429:
    // back off and retry
default:
    log.Println(apierr.StatusCode, apierr.RequestID)
}
```